**Rogue free Claude accounts left by an Okta email mismatch**

When Okta's SCIM and SSO emails disagreed and organization creation was open, people in an Enterprise plan or Console organization may have ended up creating free personal Claude accounts outside the organization. Cleaning up these rogue accounts goes through the Support team. To keep it from recurring, so that unprovisioned people get a clear error and no free account, open the organization's Identity and access settings and turn on "Restrict organization creation."